A translation agency runs many Claude workspaces, and its lead developer prefers a repeatable Python script to clicking through screens. His first task is telling Anthropic which Amazon S3 bucket the agency intends to use.

The Admin API suits scripted setup of customer-owned storage, the Enterprise Frontier Safeguards (beta) option that keeps a workspace's Sealed Safety Data in your own bucket. In the Python SDK, he creates an External Storage, Anthropic's record of the bucket. `ANTHROPIC_AUTH_TOKEN` must hold an `org:admin` access token from an account with the admin role, with `ANTHROPIC_API_KEY` unset.

```python
client = anthropic.Anthropic()

storage = client.beta.organization.external_storage.create(
    display_name="Claude retention",
    provider_config={
        "type": "aws",
        "account_id": "111122223333",
        "bucket_name": "acme-claude-retention",
        "region": "us-east-1",
    },
)

print(f"id: {storage.id}")
print(f"status: {storage.status.type}")
```

`storage.id` is the identifier that later steps need, and `storage.status.type` reports the registration's status.